**`.claude/commands/` files in the Claude Agent SDK**

`.claude/commands/` holds custom command files, flat Markdown files whose filenames become command names. They are an older form, with skills as the recommended successor, but existing ones keep working in Claude Agent SDK sessions. A file at `.claude/commands/deploy.md` creates the `/deploy` command. It works the same way as a skill stored at `.claude/skills/deploy/SKILL.md` would.